Looking over a prospect briefing, a cloud consulting partner spots a large technology company's name and cannot tell whether the prospect buys from it, sells to it or competes with it.

The Sales/BD (business development) template in the S&P Global plugin's tear-sheet skill prevents this by requiring a parenthetical descriptor on every entry in its Key Relationships & Ecosystem section. The stated reason is that the rep should understand what the relationship means, not just who it is with. The template's illustrative entries show the pattern of a name, a role and a description in parentheses:

```
AWS — vendor (primary cloud infrastructure)
JPMorgan Chase — customer (enterprise analytics platform deployment)
Deloitte — partner (implementation for enterprise clients)
Bloomberg — competitor (financial data terminal)
```

These lines are format examples. The requirement applies to all four lists: Customers, Vendors / Technology, Partners and Competitors.